**Context window for `/login` terminal sessions on a Claude apps gateway**

Claude Code terminal sessions signed in to a Claude apps gateway through `/login` use the 1M context window for Opus 4.7 and later, Sonnet 5 and later, Haiku 5.5, and the Fable models. By default they compact near the auto-compact window tuned for the model, and on these models that value is 400K tokens. A machine running a Claude Code version before v2.1.334 needs an update to get these defaults.